**Q: New to this. What does a self-hosted environment for Claude Code actually do out of the box, and can I change it?**

A Claude Code self-hosted environment (public beta, Team and Enterprise plans) runs cloud sessions on your own infrastructure. The work is done by a runner, a process that you deploy. Left unconfigured, the runner does three things for a session: it clones the session's repository, spawns Claude Code, and cleans up afterwards.

When those defaults don't fit, you have extension points. Wrapper scripts handle jobs such as provisioning per-session credentials, lifecycle hooks let you customize stages of the session, and on-demand runner spawning starts runners as needed. The customization ranges from per-session credential provisioning to replacing checkout entirely.